An insurance tech developer wants Claude to pull tables out of claim PDFs, complete forms and combine attachments. He has written the instructions but is stuck on the short summary at the top, unsure how to fit in both the abilities and the moments they are needed.

For an Agent Skill, that summary is the `description` in the `SKILL.md` frontmatter. An effective one lists the capabilities first and follows with a "Use when" clause naming triggers. Anthropic's PDF example matches his case:

```yaml
description: Extract text and tables from PDF files, fill forms, merge documents. Use when working with PDF files or when the user mentions PDFs, forms, or document extraction.
```

The first sentence tells Claude what the Skill does. The second names the situations and words that should lead Claude to select it.